# The scope of the MCP Events primitive

Agents often need to act when nobody is asking, for instance on a new email or a push to a repository. SEP-3415, created 2026-10-05 and now Final, answers this with an Events extension to the Model Context Protocol. What follows describes the design as accepted; the current specification holds the authoritative requirements.

The first boundary concerns resources. MCP already had resource subscriptions, and extending them was a possible route. Resources, however, are content-addressed: a URI maps to a representation, and the model has neither parameters nor cursors (opaque markers for resuming). Attaching filter arguments, replay and three delivery modes would distort that model more than a parallel primitive costs. The proposal therefore introduces a new `events/*` primitive, and it leaves open the question of folding resource subscriptions into events later. The new primitive has its own namespace, because the `events/` method prefix and the `notifications/events/` notification prefix are both reserved for it.

Within that namespace the extension is broad in one respect. It offers poll, push and webhook delivery, a departure from MCP's habit of offering a single way to do something. The justification is that events have to reach disjoint deployment topologies. The price is about three times the specification and SDK surface, along with two cursor placements and two subscription lifecycles.

In another respect it is narrow. Multimedia and high-throughput streams are out of scope, since streaming media has fundamentally different transport, framing and backpressure requirements. Designing for event rates at human and automation scale keeps the SDK surface tractable, and a media primitive would need a separate proposal.